Jorge, a freelance consultant, once lost a demo when the outside server hosting his page's charting script went down. Now he wants an interactive tool for picking a dashboard layout, and he asks whether it could fail the same way.

The playground skill in Anthropic's claude-plugins-official repository rules out that failure. Every playground it builds, a page with controls, a live preview and a copyable prompt, must be a single HTML file. All CSS and JavaScript are inlined in that file, and external dependencies are not allowed. The skill gives its reason among its common mistakes to avoid: "External dependencies → if CDN is down, playground is dead". A CDN here is the outside service that would deliver such files. A playground that meets the requirement carries its own styles and scripts, so Jorge's file needs nothing fetched from a CDN.